An office IT generalist wants the smallest working example of a clickable contact list inside a chat, and needs to know what to install and which files to create.

The `build-mcp-app` skill in anthropics/claude-plugins-official includes a minimal picker scaffold for an MCP app, an MCP server that also serves interactive widgets. It installs four packages:

```bash
npm install @modelcontextprotocol/sdk @modelcontextprotocol/ext-apps zod express
```

There are two files. The server, `src/server.ts`, registers the `pick_contact` tool with `registerAppTool` and the HTML resource `ui://widgets/picker.html` with `registerAppResource`, both imported from `@modelcontextprotocol/ext-apps/server`. The tool returns contacts as JSON and points to the resource through `_meta.ui.resourceUri`. The widget, `widgets/picker.html`, draws the list and sends a message when a contact is clicked.